`Company` is the `edgartools` class for looking up a company by ticker or CIK, as shown in the `edgartools-sec-data` skill of anthropics/cwc-workshops. The object exposes `name`, `cik` and `industry`. Its `get_filings` method lists filings of one form, such as "10-K", "10-Q", "8-K" or "DEF 14A", and `.latest()` returns the most recent. A filing carries `form`, `filing_date` and `accession_no`.

```python
from edgar import Company

company = Company("NVDA")              # by ticker (or CIK)
company.name, company.cik, company.industry

filings = company.get_filings(form="10-K")
latest_10k = filings.latest()
latest_10k.form, latest_10k.filing_date, latest_10k.accession_no
```